**Where Enterprise Admin API scope names break the pattern**

Most scopes that an Enterprise Admin API key can hold come in pairs, a `read:` scope and a `write:` scope with the same noun. Guessing a name from that pattern fails in several places.

*The noun changes.* The Connectors API, which is in beta, pairs `read:connectors` with `write:connector_requests`. The first reads the organization's connectors, what each custom role allows on them, members' connector requests, and blocks. The second approves and denies those requests and sets and removes blocks.

*The write scope also reads.* For the IP allowlist endpoints of the Admin API, also in beta, `read:ip_allowlist` reads the organization's allowlist, while `write:ip_allowlist` reads it and replaces it. Other write and delete scopes don't cover read endpoints.

*One scope serves two APIs.* `read:analytics` opens the Claude Enterprise Analytics API, with its engagement, adoption, cost, and usage reports, and also the Usage and Cost Analytics API, with its token usage and cost reports.

*A read scope stands alone.* `read:academy` lets a key read Claude Academy enrollments. Members' email addresses are part of that data.

*The verb is `delete`.* In the Compliance API, `delete:compliance_user_data` removes chats, files, projects, project documents, and code artifacts such as Claude Docs documents. It works only while the Compliance API is on. A deleted chat takes its other artifacts with it, but its code artifacts remain.